**Does every service in the MCP tunnel compose file get the same hardening?**

Not all of them do. In the reference Docker Compose file for MCP tunnels on Claude Platform (research preview), the optional sample service `hello-mcp` uses the tag `python:3.13-slim` and shares just `restart: unless-stopped` with the other long-running containers. The fuller set adds an image pinned by digest, `user: "65532:65532"`, `read_only: true`, `no-new-privileges:true`, `cap_drop: ALL` and `stop_grace_period: 30s`, with logs capped by `max-size: "10m"` and `max-file: "3"`. The two long-running services that carry this whole set are `mcp-proxy` and `cloudflared`.